**When is it safe to resume refreshing everyone?**

Only after one customer's refresh has come back with new tokens. The question arises in Linked billing (beta, part of Claude Platform OAuth) when a timeout, a `5xx` response or a lost network connection forced you to give up refreshing a customer. Such failures can signal a fault at `auth.claude.com` that would take more connections with it. Your other customers' refreshes therefore stay paused while you test with one. Should the test return `invalid_grant`, pick a different customer. Any other outcome leaves the pause in place.